**Whose system prompt does the Claude advisor model run under?**

*I figured it inherits my whole request setup: same system prompt, same tools, same context management.*

It inherits none of those as its own setup. During a call to the advisor tool (beta), the advisor model runs under a separate system prompt supplied by Anthropic, with no tools and no context management.

Your system prompt isn't hidden from it, though. The advisor receives the transcript of the executor, the model carrying out the task, as quoted context, and that transcript contains your system prompt and your tool definitions. So the advisor can read what you told the executor and which tools exist, but it can't call any of them.